A missing save option during a sign-in in Claude's browser can mean that Claude can't store credentials for that website, since not all sites may be supported. A login that disappears right after saving may have been removed by Claude because the site rejected the password. Two accounts on the same site can't both be stored, as the limit is one per site. These rules belong to saved logins, a beta feature rolling out gradually to US users on Pro, Max, and Ultra plans.